**`system`, `system_` and `System`: one field, three spellings**

`system` is the top-level request field of the Claude Messages API that holds an instruction meant to be in force from the first turn of a conversation. The Ruby SDK spells it `system_`, and the C# and Go SDKs spell it `System`. Timing decides placement: this field is for instructions that start at turn one, while an instruction that starts partway through goes into `messages` on models that support mid-conversation system messages. In Python:

```python
message = anthropic.Anthropic().messages.create(
    model="claude-opus-5-6",
    max_tokens=1024,
    system="Reply in French.",
    messages=[{"role": "user", "content": "Hello, Claude"}],
)
```